**Our product is mostly short lookups with little reasoning. Zero drops in the replay, so we pass preserved thinking by default, right?**

No. Zero dropped blocks is the result you want only when the test slice replays thinking on most turns. On any other slice the zero is a broken measurement, because the Claude API's check (on Claude Fable 5.1, Opus 5.5+ and other preserved-thinking models) had little or nothing to compare against your `system`, `tools` and earlier messages. If production really carries little thinking, report that as a finding about your exposure to the check, and do not record it as a pass. To test the harness itself, build a separate capture whose assistant turns hold thinking.